A seller looking at an Etsy monthly statement or payment account may ask why Etsy charged them, or what a particular fee line means. Product Pricing for Etsy, a plugin in the Claude marketplace, includes a skill for those questions. It goes through the fees and charges, totals them by type, and shows the amount that remains. The skill's name is `explain-etsy-bill`.